**First macOS step: a memory directory owned by the worker's user**

The account that runs your self-hosted Claude Managed Agents worker must own the directory where memory stores (beta) land on a Mac. You may choose the location, provided that the `mnt` line in `/etc/synthetic.conf` points to the same place, but `/System/Volumes/Data/mnt` is the only one Anthropic has tested. The command below uses it. Swap `"$USER"`, your own username, for the worker's account name when the two differ.

```bash
sudo mkdir -p /System/Volumes/Data/mnt/memory && sudo chown "$USER" /System/Volumes/Data/mnt/memory
```